A recipient's leverage rises, and so does the sender's §512(f) exposure for misrepresentation, when a DMCA takedown notice is not properly compliant. That does not guarantee the content stays up, since a host may act on the notice anyway. The flaws that count are a missing §512(c)(3)(A) element, an absent perjury statement, and a signature from a person with no apparent authority. This account of defective notices comes from the respond mode (`/ip-legal:takedown --respond`) of the takedown skill in the ip-legal plugin of Anthropic's claude-for-legal repository.